**Was it the budget or the interrupt?**

To find out whether the budget paused a dynamic workflow run in a Claude Managed Agents session (beta), look beyond the run's own events. A session `stop_reason` of `budget_reached` answers the question directly. If `requires_action` is showing there, two other checks remain. One is setting `usage.list_cost` for the session against its budget. The other is finding a thread whose `session.thread_status_idle` has `stop_reason` `budget_reached`. These checks are needed because budget pauses and interrupt pauses aren't distinguished in `workflow_run.status_idle`.